# Browser use in Claude Cowork

Claude Cowork, available on the paid Claude plans (Pro, Max, Ultra, Team and Enterprise), can use a web browser while it carries out a task. With Cowork in the cloud, Claude's work runs on Anthropic's servers rather than on your computer. Browser use still reaches things on your machine, so whenever Claude drives a browser as part of a task, the Claude Desktop app has to be open there, cloud session or not.

**Which browser Claude uses.** On desktop, the default is a browser built into the Claude Desktop app. If Chrome is your preferred browser, Claude works in your own Chrome through Claude in Chrome instead.

**Web and mobile.** The built-in browser is not limited to sessions you run from the desktop app. Cowork on web or mobile can use it too, on one condition: the desktop app must be online. Cowork on web and mobile is offered on Pro, Max, Ultra and Team plans (in beta on Team), and on Enterprise plans when an owner enables it.

**Reading versus driving.** The Claude in Chrome side panel, opened from the Claude icon in the Chrome toolbar, starts a Cowork session directly. There, Claude can read the tab you are viewing without any help from the desktop app. That exception covers reading only. Once a task calls for Claude to operate a browser, the desktop app is needed again. The side panel works on all paid plans; on Enterprise, an owner first enables both Claude in Chrome and Cowork in the cloud.